A dashboard that refreshes an agent's token counts and cost each time the agent stops working can simply listen for one event in Claude Managed Agents (beta). The session sends it immediately before turning idle, for every stop reason, and also when a thread pauses because the session budget, a hard spending cap, was reached. It is never sent on a schedule. Look for `session.usage` on the session stream or in the event history, and skip polling the session.